**Does acting as a service account require Service Account User?**

An admin who wants Claude Tag to act as a dedicated Google Cloud service account might expect to need the role named **Service Account User**. That form of the connection functions without the permission to attach a service account to a workload, and the permission should be avoided. With it, Claude could put a service account on a workload it is able to create, and the code there could get a Google credential usable outside Claude. The permission in question is `iam.serviceAccounts.actAs`, and `roles/iam.serviceAccountUser` is a role that carries it.